**Redeeming the projected Kubernetes token for an Entra token**

To turn an Azure Kubernetes Service (AKS) pod's projected service account token into a Microsoft Entra token for Claude API federation, send these form fields in a POST:

```text
client_id=<value of AZURE_CLIENT_ID>
grant_type=client_credentials
scope=api://<APP_ID>/.default
client_assertion_type=urn:ietf:params:oauth:client-assertion-type:jwt-bearer
client_assertion=<contents of the file at AZURE_FEDERATED_TOKEN_FILE>
```

`AZURE_CLIENT_ID` is the managed identity's client ID, and `<APP_ID>` is the client ID of the app registration representing the Claude API audience. The Entra token comes back as `access_token` in the JSON response. The destination is Entra's token endpoint, `https://login.microsoftonline.com/{AZURE_TENANT_ID}/oauth2/v2.0/token`.